**Getting a new address onto upcoming Claude Enterprise invoices**

An organization on a Claude Enterprise plan or a sales-assisted Team plan can put a new address on its future invoices by editing it directly, and the edit applies immediately to invoices issued afterward. The place to do this is Settings > Billing > Billing Addresses. Self-serve Team plans work differently, since their address is matched automatically to the payment method.